An architecture practice uses Claude Enterprise, and its operations developer builds a quarterly review pack by asking project leads to copy their conversations into a shared folder. Submissions are incomplete, attached files go missing, and nobody can list who has been using Claude.

The Compliance API replaces that manual collection. For Claude Enterprise organizations, it retrieves activity, chats, files, projects, session transcripts, and users for audit and export. The developer's own code calls Anthropic's API and pulls the records it needs, so the review pack can draw conversations, their files, and the user list from one feature.

This retrieval happens after the fact, which suits a quarterly review. It differs from Inference hooks, the Claude Enterprise feature in which Anthropic asks the organization's AI security server for an allow or deny verdict before inference runs.